# Worked Example: One Asana Task, from Input to Confirmation

This example follows a Claude Code plugin command that creates an Asana task through an MCP (Model Context Protocol) tool. It applies the tool-usage reference in the mcp-integration skill of Anthropic's plugin-dev toolkit.

**Before the call.** The reference recommends that the command validate its parameters first. For a task, that means checking that the title is not empty, that a workspace ID is provided and that the due date is in YYYY-MM-DD format. When a check fails, the command asks the user for the missing data instead of calling the tool. When every check passes, it calls the tool and handles any tool errors gracefully.

**The call.** Each MCP tool has a schema that defines its parameters, and according to the reference Claude structures the call from that schema automatically. The illustration of the internal call pairs a `toolName` with an `input` object:

```typescript
// Claude generates this internally
{
  toolName: "mcp__plugin_asana_asana__asana_create_task",
  input: {
    name: "Review PR #123",
    notes: "Code review for new feature",
    workspace: "12345",
    assignee: "67890",
    due_on: "2025-01-15"
  }
}
```

**If it succeeds.** The command pulls the relevant data out of the response, formats it for display, confirms the result to the user and includes relevant links or IDs. In this case the user would be told that "Review PR #123" was created, with a link to it.

**If it fails.** The command first works out the type of error, such as auth, rate limit or validation. It then gives a helpful message and suggests steps to remedy the problem, and it does not expose internal error details to the user.